Significantly larger projects without giving up high accuracy: that was the benefit one customer saw in Claude Sonnet 4's 1M context window when Anthropic announced it on August 12, 2025. The same customer called the model its go-to choice for code generation workflows and said it consistently outperformed other leading models in production. These claims came from Eric Simons, CEO and Co-founder of Bolt.new, whose browser-based development platform integrates Claude.